Some instructions are known before the first turn and hold throughout, while others surface after the work has started. "You are a code review assistant. Be concise." is of the first kind, and in the Claude Messages API it still belongs in the top-level `system` field. "From now on, every suggestion must include explicit type annotations." is of the second kind. A late rule like that, or any addition that must not invalidate the prefix stored by prompt caching, goes into `messages` with `role: "system"`. That entry is a mid-conversation system message, supported on models including Claude Opus 5.6.